One shared settings file feeds both the test runner and the live service of a pet-adoption matching bot on Claude Haiku 5.5. An engineer wants to add a test option there for convenience, although the bot still rewrites earlier turns in three known places.

The option is the preserved-thinking enforcement field, set to `drop_block` or `error`. On the Claude API it decides what happens when a replayed `thinking` block no longer matches the conversation that produced it: the reasoning after the edit is dropped, or the request fails. Every request carrying the field is opted into enforcement. Through the shared file it would reach production, and each conversation that already breaks would start losing reasoning or failing at once.

The field belongs in the test runner's configuration only. Production code should not carry it until the fixes for those three history edits have landed.